A property manager notices that invoices and tax notices in his Gmail get tagged automatically, but tenant messages that only mention a "deposit" slip through untagged. He wants those caught as well.

His tagging comes from the Accounting Email Listener, the Python script in the email-agent demo of the anthropics/claude-agent-sdk-demos repository. It detects accounting emails by keywords such as invoice, receipt, payment, bill, expense, budget, tax, payroll, financial statement, reimbursement, purchase order and audit, among many more financial terms. Emails that match receive the 'finance' label. To cover his own vocabulary, he opens `accounting_email_listener.py` and adds the word to the `ACCOUNTING_KEYWORDS` list:

```python
ACCOUNTING_KEYWORDS = [
    'invoice', 'receipt', 'payment',
    'deposit',
    # ...
]
```

The `# ...` line stands for the keywords already in the list, which he keeps in place.